Match, check, add: that is the order in which files reach Etsy listings, according to the Claude marketplace listing for one Etsy plugin. Claude works out which listing each file belongs to, the seller looks over the pairing, and only after that are the files added. The plugin that describes this sequence is Bulk Photo & Video Upload for Etsy.